# Three places to add a Claude Tag channel rule, compared

A channel rule in Claude Tag attaches a bundle of access to Slack channels by name pattern. An Owner of the Claude organization can create one from three spots under **Claude's access** at `claude.ai/admin-settings/claude-tag`. They differ in how many workspaces the rule can reach.

| Starting point | Steps | Reach |
| :- | :- | :- |
| **Channels** tab | **Add**, **Add a channel rule…**, then set **Applies to**, **Channel name pattern** and **Bundle**, and select **Add** | All workspaces or one |
| **Auto-join channels** table, under **Channels** on the **Advanced** tab of the **Slack** page or a workspace's page | **Add bundle** on the pattern's row, preceded by **Add pattern** if the row is missing | Every connected workspace from the **Slack** page; only that workspace from a workspace's page |
| Bundle's page | **Add place** under **Where it applies**, type a pattern such as `inc-*` under **Where**, select **Create channel group**, pick the workspace under **Applies to** if you have several, then **Add** | One workspace; saves at once |

## Org-wide rows

A workspace's **Auto-join channels** table also shows the organization's patterns, labeled **Org-wide**. Attaching a bundle to one of those rows from the workspace's table produces a rule limited to that workspace's matching channels. The pattern text is edited on the **Slack** page.

## Which channels receive the bundle

Within its reach, a rule grants the bundle in each matching channel Claude is in. That includes channels where Claude was invited long before the rule was created. The exception is a channel whose name matches a blocked pattern: it remains off-limits even though the rule matches, apart from some Enterprise Grid setups.